**How do I change what role a service account has in one of my workspaces through the API?**

Use the Update Service Account Workspace Member endpoint, which belongs to the beta organization part of the Claude API. Its job is to change the role a service account holds inside a given workspace. The call is:

```
POST /v1/organizations/workspaces/{workspace_id}/service_accounts/{service_account_id}
```

Put the workspace ID and the service account ID in the path, and send the new role as `workspace_role` in the JSON body. Authentication needs an OAuth access token carrying the `org:admin` scope, because Admin API keys are refused here. The endpoint works only on explicit memberships, and it fails for archived workspaces and archived service accounts.